**`DEST`, `OWNER`, and `PROXY_SAN` in a CA replacement**

`DEST`, `OWNER`, and `PROXY_SAN` are values in the certificate authority (CA) script for Claude Code's self-hosted Agent Proxy, and their use depends on the platform. For a Kubernetes pod, run the script with the pod's `DEST` and `OWNER` values. Then put the new files in a new Secret, point the pod at it, and wait for the rollout. For a VM, set `PROXY_SAN` in the script to the address that runners connect to.